**Gateway boot validation in Claude Code 2.1.232**

The gateway's `desktop:` overlay, which carries Claude Code Desktop settings, was widened in Claude Code 2.1.232 to accept every released Desktop setting instead of 11 hand-listed keys. Its contents are validated at boot against Desktop's own schema, and an unknown or invalid key fails boot. The release added further boot failures for empty `managed.policies[].match.groups` or `admin.admin_groups` entries and for malformed `email_domain` values (empty, or containing `@`, whitespace or commas). Before, such values silently matched no one or granted admin access.